While planning next quarter's work, the maintainer of an incident-response assistant notices that the service still calls `claude-mythos-5-1`. She wonders whether that is the latest model in its family and whether she must work out an upgrade by trial and error.

Claude Mythos 5.1 is not the newest Mythos model. The current one is Claude Mythos 5.2. Anthropic publishes migration guidance that describes what changes when moving from Claude Mythos 5.1 to Claude Mythos 5.2, and it appears within the migration guide for Claude Fable 5.2. She can plan the move from that guidance.

The existing integration still points at a live model. Claude Mythos 5.1 has the status Active (verification required), and its retirement date is no sooner than September 1, 2027.